**Code review question: a teammate's Python service streams a Claude Managed Agents session, runs custom tools on `allow`, and prompts a person on `ask`. What should I flag?**

A plain loop over `agent.custom_tool_use` events that branches on `evaluated_permission` has three gaps. It has no handling for a dropped stream or a restart. It leaves confirmations for built-in tools and MCP tools unanswered. It also has a timing hole: a call can close while the person is still deciding, for example after an interrupt or a denial from another client, and the loop runs the tool anyway.

For production code in Python, TypeScript, or Go, suggest the SDK's tool runners, which reconnect for you. Otherwise your teammate has to write the reconnect logic. Managed Agents is in beta (header `managed-agents-2026-04-01`).